Before a clinical study proceeds, a generated protocol has to pass through several hands. A biostatistician reviews it and validates the sample size, and an IRB reviews and approves it. Clinical experts and regulatory consultants are engaged, the protocol and informed consent get legal review, and site investigators review it and give input. The sponsor completes every item marked [TBD]. These requirements, together with an FDA Pre-Submission meeting, are stated by the clinical-trial-protocol-skill in the anthropics/life-sciences GitHub repository.